**Output format rules in `final_summary_prompt`**

`final_summary_prompt`, the prompt that merges chunk summaries in Anthropic's Python meta-summarization example for the Claude API, repeats the formatting instructions of the single-document prompt. Claude is asked for bullet points nested within an XML header for each section, for "Not specified" wherever the document doesn't explicitly state something, and for no preamble. The prompt ends with these lines:

```text
Provide the summary in bullet points nested within the XML header for each section. For example:

<parties involved>
- Sublessor: [Name]
// Add more details as needed
</parties involved>

If any information is not explicitly stated in the document, note it as "Not specified". Do not preamble.
```